An IT administrator named Dale gets a ticket from an employee whose laptop runs strict security software. The employee can't log in to a remote MCP server from Claude Code, and the ticket quotes this message:

```text
No available ports for OAuth redirect
```

For an OAuth sign-in to a remote MCP server, Claude Code starts a local listener that receives the sign-in callback. This error means Claude Code couldn't bind a local port for it. Something on the machine is preventing it from listening on `127.0.0.1`, for example security software or a sandbox policy that denies local listeners. Dale checks whether either one blocks processes from listening on `127.0.0.1` and allows Claude Code to bind a local port. The employee then starts the sign-in again, for example by selecting the server in `/mcp`.